Making an argument mandatory for a developer-defined tool means naming it twice in the tool's schema. For the custom `run_linter` tool of a Claude Managed Agents agent (beta `managed-agents-2026-04-01`), the argument is `file_path`. It is first declared under `properties` as `{"type": "string", "description": "Path to lint"}`. It is then listed in `"required": ["file_path"]`. Both keys sit beside `"type": "object"`, and the three together form the value of `input_schema` on the tool's entry in the `tools` array of `POST /v1/agents`.